A controller at a stamping plant opens the morning report hoping to see what last night's stoppages cost, but nobody has ever agreed on a dollar figure for an hour of a line standing still. The report comes from morning-plant-pulse, the overnight skill in the Claude for Manufacturing plugin (a reference implementation, not actively maintained), and one of its steps is to price the plant's losses. When the downtime cost-per-hour is not available, the skill tells Claude to price scrap only and to say that downtime is unpriced. The controller should therefore find a scrap figure and an explicit statement that downtime carries no price, and can read the priced losses knowing they cover scrap alone.